**My tools return huge logs. Since Claude doesn't write those, they're free under a task budget, right? Also, could I set `type` to dollars or seconds?**

No on both counts. In the Claude API's task budgets feature (beta, header `task-budgets-2026-03-13`), `total` is the number of tokens Claude can spend across the agentic loop, and it is one pool covering four things: thinking, tool calls, tool results and output. Those logs come back as tool results, so they draw on the same `total` as the text a supported model such as `claude-opus-5-6` generates. Size the number with that in mind.

As for `type`, it always takes the value `"tokens"`. The object sits inside `output_config`:

```json
{ "task_budget": { "type": "tokens", "total": 64000 } }
```